For Claude to analyze current code in a project that has a GitHub repository attached, the project's content needs regular refreshing. Make a particular point of it ahead of any new analysis, and again whenever the repo is known to have changed significantly. In Claude's GitHub integration, the control that performs this refresh is the project's "Sync" icon.